For now, a small hosting company cannot separate its agent's scripts from the machine's credentials, yet deleting a customer's old backups must have a technician's real consent.

In the Python reference custom tool loop for Claude Managed Agents (beta), the first processed `user.tool_confirmation` decides a call regardless of sender. A script that can use an API key, a Claude API access token or a self-hosted worker's cloud credentials could send one itself. Keeping those out of reach is the primary defense. Failing that, the client records its user's answer before sending it, and runs an `ask` call (one paused for approval) only if that record allows it.

```python
async def confirm(call) -> None:
    approved = await approved_by_user(call.name, call.input)
    save_decision(call.id, approved)  # your own storage, written first
    await send(
        {
            "type": "user.tool_confirmation",
            "tool_use_id": call.id,
            "result": "allow" if approved else "deny",
        }
    )
```

The developer's execution path then checks the saved decision before running the tool.